Omar leads a small data engineering team and is drafting a checklist for reviewing agents. For each tool he wants a box for every permission setting that Terraform can report, so he needs the full set of choices.

In the Anthropic Terraform provider's `anthropic_beta_agent` data source, which retrieves a Claude Managed Agents agent, the `bash`, `edit` and `glob` tools each have a `permission_policy`, the permission policy for tool execution. It has three read-only nested options: `always_allow`, `always_ask` and `auto`. For `bash`, the paths are:

```
tools.agent_toolset_20260401.configs.bash.permission_policy.always_allow
tools.agent_toolset_20260401.configs.bash.permission_policy.always_ask
tools.agent_toolset_20260401.configs.bash.permission_policy.auto
```

The `edit` and `glob` tools have the same three options under their own names. Omar's checklist gets three boxes per tool. Each option has the type Attributes rather than String or Boolean. The provider is in public beta, so breaking changes are possible.